What keeps an intermediate network from altering an MCP payload on its way to your proxy in Claude Enterprise? Encryption from Anthropic to the proxy does, and that MCP tunnel layer is the TLS session. A client with no valid token is kept from picking up the tunnel's requests by a different layer, the tunnel client's outbound TLS connection, which a connect token authenticates. Traffic that has already arrived at a server and tries to use its tools without authorization meets the third layer, OAuth sign-in, required separately on each MCP server.